**Headers meant for `ant` showing up in other programs**

Claude Code, or a program built on the SDK, may start sending HTTP headers that were set up only with the `ant` CLI in mind. The cause is an exported environment variable: once exported, it reaches the other programs running in that terminal, and those that read it attach its headers to their own requests. The variable in question is `ANTHROPIC_CUSTOM_HEADERS`, which holds one `Name: value` header per line.